An associate at a law firm handles disputes for several clients and wants each client's files kept apart when she runs infringement reviews.

The infringement-triage skill in the ip-legal plugin (Anthropic's claude-for-legal repository) handles this with matter workspaces. Claude checks `## Matter workspaces` in the practice-level CLAUDE.md. If `Enabled` is `✗`, the default for in-house users, the skill uses practice-level context and the matter machinery stays invisible.

When workspaces are enabled and no matter is active, Claude is told to ask which matter applies. She answers `practice-level` or runs:

```
/ip-legal:matter-workspace switch <slug>
```

Claude then loads that matter's `matter.md` for context and overrides, and writes outputs to:

```
~/.claude/plugins/config/claude-for-legal/ip-legal/matters/<matter-slug>/
```

Another matter's files are never to be read unless `Cross-matter context` is `on`.